A recent graduate studying for the bar needs several minutes to dig out old practice questions and worries that the setup interview will roll on without him. The law-student plugin's cold-start-interview skill, from Anthropic's claude-for-legal repository, tells Claude to pause for real answers. When a question needs more than a quick tap, Claude is to say "This one needs a typed answer — I'll wait" and hold the next question until he responds.

Uploads get their own handling. For syllabi, outlines, graded essays, old exams and MBE sets, he has three choices: paste the contents, share a file path, or say "skip for now." If he skips, the gap is flagged in the practice profile, the configuration file that setup writes, so he can fill it later. The skill instructs Claude to actually wait after making this offer and not to move on silently.